Separation of duties for Agent Skills means that Skill authors should not be their own reviewers. It applies in the create and review step of the enterprise lifecycle, alongside two requirements that precede approval. One is a security review using the review checklist, which includes reading all content in the Skill directory and checking for hardcoded credentials. The other is an evaluation suite, a set of representative queries that tests how the Skill performs with Claude.